**Bids in different currencies get converted and ranked together, and blank tooling means free, right?**

Neither holds in Claude for Manufacturing's `supplier-quote-request` skill. Bids in different or unstated currencies are not ranked against each other, no conversion is done, and each price stays as stated. For blanks, the skill's rule is "Absent is not zero": a missing tooling price is shown as "not stated" rather than $0, and a missing lead time is not treated as the fastest. Below the comparison tables, Claude is told to list the suppliers who have not responded, with days past due, and every off-format bid with its `fields_missing`, the named list of mandated fields that the supplier did not supply.